**Troubleshooting: Test connection fails for Inference hooks**

In a Claude Enterprise organization, the Inference hooks endpoint dialog box in claude.ai has a **Test connection** control. It sends a synthetic test prompt to your AI security server, the service that returns allow or deny verdicts. Match a failure to its entry below.

**URL rejected.** The address failed a structural check. It has to be an `https://` URL on port 443.

**Private or internal IP.** The host in the URL is a private or internal IP address, an IPv6 address, or `localhost`. Move the server to a publicly routable host. Exposing a local machine through ngrok or another reverse tunnel is no workaround, since Anthropic's network policy blocks those hosts. Host it on a domain you control.

**Transport error.** DNS resolution, the TLS handshake, or the connection itself failed. A hostname that resolves to a private address also produces this result.

**Timeout.** No verdict arrived within the timeout.

**Non-200 status.** The server replied with something other than HTTP 200, the only status accepted for a verdict. Redirects count as failures because they aren't followed, so enter a URL that answers directly.

**Unparseable response.** A reply came back, but its body isn't a valid verdict.

**Signing secret required.** The organization has no signing secret, so the test would go out unsigned. Click **Generate secret** under **Request signing** and run the test again.

When your server rejects the caller even though custom headers are saved, look at the form. The test sends the URL and headers entered there at that moment, not the stored ones, so retype the header values first. A successful run reports whether the verdict was allow or deny, along with the round-trip time Anthropic measured.